**Can downloads go in `/task` when uploads come from `/task/uploads`?**

No. The folder `/task` contains the upload root, and that produces a configuration error. Choosing `/task/uploads/saved`, or `/task/uploads` itself, fails in the same way, while the sibling `/task/downloads` is a separate location. Inspect the real layout on disk too, because the check may not notice a symlink that makes the two folders identical or places one in the other. The rule belongs to the file policy of the beta browser toolset that Claude uses through Anthropic's SDKs: `BetaLocalFilePolicy` for Python and `BetaNodeFilePolicy` for TypeScript.